# Decision guide: controlling agents in Claude Code 2.1

Claude Code, Anthropic's agentic coding tool, gained several agent controls in versions 2.1.0 and 2.1.2. Subagents run through the Task tool, and frontmatter means the fields declared at the top of a skill, slash command or agent file.

**To run a skill apart from the main context,** set `context: fork` in the skill's frontmatter. Since 2.1.0 this runs skills and slash commands in a forked sub-agent context. Add the `agent` field to specify the agent type, and write `allowed-tools` as a YAML-style list if that reads more cleanly.

**To keep one agent from being used,** disable it with `Task(AgentName)`, either in `settings.json` permissions or with `--disallowedTools` (2.1.0). If the concern is built-in tools instead, `--tools` restricts them in interactive mode.

**To attach a hook to a single agent,** define it in the agent's frontmatter. Version 2.1.0 supports PreToolUse, PostToolUse and Stop hooks there, scoped to that agent's lifecycle. It also brought hooks to skill and slash command frontmatter, added the `once: true` hook config, and let plugins ship prompt and agent hook types in addition to the command hooks they were limited to before.

**To tell a startup hook which agent is active,** read `agent_type` from the SessionStart hook input. It arrived in 2.1.2 and is populated if `--agent` is specified. That release also added `FORCE_AUTOUPDATE_PLUGINS`, for plugin autoupdate while the main auto-updater is disabled, and set the SDK's minimum zod peer dependency to ^4.0.0.

**When deciding whether to deny a request,** remember that from 2.1.0 a subagent continues after a permission denial and can try another approach. The same version also continues a response cut off by the output token limit instead of showing an error.